**Review checklist for a Claude Office add-in manifest build**

Before deploying a manifest generated by `build-manifest.mjs` from the `claude-for-msft-365-install` plugin, check the arguments against these points.

**Is the Entra chain complete?** The key `gateway_auth_source=entra`, which makes the add-in use the user's Entra access token as its credential, cannot stand alone. It needs `entra_scope`, and through it `graph_client_id` and `entra_sso=1`, a rule that the build script enforces.

**Are there leftover gateway keys?** A `gateway_token` beside `gateway_auth_source=entra` is ignored and draws a warning from the script. `gateway_auth_header=authorization` is implied, so it can be omitted.

**Was the Foundry scope copied from Microsoft's SDK docs?** The SDK and managed-identity docs give `https://ai.azure.com/.default`. A Foundry resource accepts that audience as well as `cognitiveservices.azure.com`, but the former belongs to the credential-based SDK flow (`DefaultAzureCredential`, `az login`, service principal), where no app-registration delegated permission is involved. The add-in's per-user sign-in should use `cognitiveservices.azure.com/.default`.

**Is `mcp_servers` single-quoted?** Its value is JSON passed as a shell argument:

```bash
mcp_servers='[{"url":"{{gateway_url}}/deepwiki/mcp","label":"DeepWiki","headers":{"Authorization":"Bearer {{gateway_token}}"}}]'
```

A list set here applies to the whole organization. Per-user lists belong in the bootstrap endpoint, the customer-hosted source of per-user configuration.

**Is `otlp_headers` URL-encoded?** This key supplies authentication headers for the OpenTelemetry collector as `key1=value1,key2=value2`, the format of `OTEL_EXPORTER_OTLP_HEADERS`, and its value must be URL-encoded in the manifest.